A "blastbox" is Jack Hayford's term for the containment Outtake built around its Recon Agent, a cyber investigator on Claude. Since the agent has a file system and bash and is sent into adversarial environments, Hayford, who leads engineering for Outtake's agent platform, called this the most important problem the team had to solve: trying to hide the agent from sensitive internals without hindering it. Outtake's approach assumes the agent might get hijacked and engineers the surrounding system to contain the damage. Security looks different from agent to agent depending on purpose, however, and not all agents are blastbox candidates.